**Q: I've been editing `config.py` in the Agent SDK workshop breakouts and want to see where those settings become real SDK options. Where's the wiring?**

Look at the function `_build_options()` in `_shared/agent_base.py`. The `_shared/` directory is the framework that every breakout in Anthropic's Agent SDK workshop uses, and `_build_options()` translates a breakout's config, which holds its component picks and system prompt, into SDK options.

The guided demo has a counterpart: `build_options()` in `01-guided-demo/agent.py` follows the same pattern. Watch the names, since the breakout function starts with an underscore and the demo function does not. The workshop suggests comparing the two as a way to understand the plumbing if you finish your breakout early.